The manager of a touring folk band is choosing cities for next season and wonders where the band's Threads audience is located and what kinds of people make it up.

Threads Insights - Automations.app, a plugin in the Claude marketplace made by Automations.app, includes a skill named `threads-audience-demographics`. It interprets aggregate Threads audience locations or demographic breakdowns, meaning figures about the audience as a group, and it does so without exposing individual data. The manager therefore gets a reading of the overall picture, not information about particular followers. The skill works with the breakdowns that are available, so what it can interpret for the band depends on which aggregate location or demographic figures exist for its account.